A web developer has his Claude credential written into a source file. Before every commit he deletes the line, and afterwards he pastes it back. Next week the app moves to a cloud host, and he knows the ritual will fail sooner or later.

The better practice is to pass the Claude API key to the application through an environment variable, so that the code never contains it. On his own machine he can use dotenv, which keeps the value in a `.env` file. That file must be added to the source control ignore file, `.gitignore` in the case of git, or the key may be published by accident.

After deployment, the cloud provider's secret management solution can deliver the key to the app as an environment variable. In cloud environments, encrypted secret storage is preferred over dotenv files.